Machine hours for a quote in the claude-for-manufacturing plugin are first derived from plant records, and the order matters. `quote-build` consults those records before opening any model, and if it finds a routing at the current revision or actuals that can be trusted, the design step only cross-checks the result. The records come from two tabs in the consolidated dataset: `routings`, kept per part, revision and operation and joined on part, and `operation_actuals`, kept per production work order and operation and joined on production work order and part.